**The error message names a keyword in my schema**

*I copied a JSON schema from another project into a Claude structured outputs request. The reply is a 400 that points at one keyword. I'm fairly new at this, so what's it asking me to do?*

It's asking for an edit to the schema. When the Claude API rejects a structured outputs schema with a 400 error, there are two things to remove: any features that structured outputs doesn't support, and any nonstandard keyword that the error names. Delete the named keyword, then check the rest of the schema for unsupported features.

If the trouble is unsupported constraints, you might not need to strip them by hand. Most SDK helpers can transform a schema that uses such constraints.